A theatre's production assistant needs sign-off on two prop rentals. The stage manager handles one, and the app instantly shows "action needed" again. The developer suspects that the background work crashed and considers rebuilding it.

In a Claude Managed Agents session (beta, header `managed-agents-2026-04-01`) with async tools, that background work is the agent's scripts, and `requires_action` is the idle reason when one of their calls waits on the developer. A repeat of it right after a reply can mean that a stop occurred as the thread started to run again: an `exhausted` error from outside a model request, reported as a `session.error` event whose `retry_status` has the type `exhausted`.

With a call still waiting, the scripts stay open, so there is nothing to rebuild. The reply that was just sent stays unread until the thread gets its next input, such as the answer on the second rental.